"NetSuite data" is too vague a description of what a connector reaches; the record should name the particular entities and fields. Alongside that, it should set down the connector's limits, its refresh method, and the exact skills it has unblocked, so that the requester sees what they actually gained. These four entries make up the registration that Claude completes once a connector works, according to the custom-connector skill in the Claude for Manufacturing plugin from Anthropic.